**Q: I'm fairly new to Claude Code plugins. Some plugins pulled in other things automatically when I installed them, and I think leftovers are still hanging around. How do I clean those up?**

Use the prune command that Claude Code added in version 2.1.121. It removes orphaned auto-installed plugin dependencies, meaning dependencies that were installed automatically and have since been left behind:

```bash
claude plugin prune
```

The same release provides a `--prune` flag for uninstalling. Running `plugin uninstall --prune` cascades, so the cleanup of dependencies is tied to the uninstall itself instead of needing a separate step.